**The 3σ tier in practice**

The 3σ tier in the AI-native SDLC playbook's Stage 6 (Maintain) applies when a reading exceeds the mean plus three standard deviations, and it is the tier where the Claude monitoring agent may act through gated routes. On a 3σ breach of the CI test failure rate, the agent quarantines the flaky test or opens a revert PR, and the review gate decides. On a 3σ breach of the post-deploy 5xx rate with a deployment in the window, it triggers the existing rollback pipeline.